**My tool ran with no arguments after a Claude stream in PHP**

*Bug report:* Odd one. I stream a tool-use request with the Anthropic PHP SDK, build the message with `MessageAccumulator`, and my stock-lookup function once received empty input. I thought the accumulator guaranteed usable arguments.

*Diagnosis:* It doesn't guarantee that. `MessageAccumulator` gathers the stream's events into a complete message and parses each tool call's input, but when the streamed input is not valid JSON, the input for that call comes back empty. An empty value like yours is consistent with that case. Your application has to validate the input between reading `$accumulator->message()` and executing the tool. For a stock lookup, confirm that the item identifier your function depends on is present, and don't run the function if it is missing.